**`WebSearchToolResultBlockContent` in the Claude Messages API**

`WebSearchToolResultBlockContent` is a union type in the Claude Messages API for the content of a web search tool result. It holds either an error object or an array of search results. Its input counterpart, `WebSearchToolResultBlockParamContent`, offers the same choice with different member types:

```
WebSearchToolResultBlockContent =
  WebSearchToolResultErrorObject or array of WebSearchResultBlock

WebSearchToolResultBlockParamContent =
  array of WebSearchResultBlockParam or WebSearchToolRequestErrorObject
```

The error object's name differs between the two forms.